**Reading the `request-id` and `anthropic-workspace-id` headers of a Ruby stream**

Two response headers of a streaming request have their own accessors on a `MessageStream` in the Anthropic Ruby SDK. The value of `request-id` comes from `stream.request_id`, while the value of `anthropic-workspace-id` comes from `stream.workspace_id`. A missing header produces `nil`, so code that logs these values should allow for that case.

```ruby
# stream comes from client.messages.stream
id = stream.request_id
puts("request: #{id}") unless id.nil?

workspace = stream.workspace_id
puts("workspace: #{workspace}") unless workspace.nil?
```